**Worked example: building both Zoom RTMS handshakes for audio and transcript**

Suppose an application wants audio and an English transcript from a Zoom meeting over RTMS, Zoom's two-WebSocket media protocol. The manual WebSocket example in the Zoom plugin for Claude (anthropics/knowledge-work-plugins) does this with two handshake messages, one on the signaling (control) socket and one on the media (data) socket.

Both are signed the same way. The client ID, an ID value and the stream ID are joined with commas, hashed with HMAC-SHA256 under the client secret and encoded as hex. For a meeting or webinar the ID value is `meeting_uuid`; for Video SDK it is `session_id`.

```javascript
function generateSignature(clientId, idValue, streamId, clientSecret) {
  const message = `${clientId},${idValue},${streamId}`;
  return crypto.createHmac('sha256', clientSecret)
    .update(message)
    .digest('hex');
}
```

The first message is SIGNALING_HAND_SHAKE_REQ. Its `meeting_uuid` field also holds a Video SDK `session_id`, its `sequence` is random, and `media_type: 9` combines AUDIO (1) with TRANSCRIPT (8).

```javascript
{
  msg_type: 1,
  protocol_version: 1,
  meeting_uuid: idValue,
  rtms_stream_id: streamId,
  sequence: Math.floor(Math.random() * 1000000),
  signature: signature,
  media_type: 9
}
```

The second message, the media handshake, sets `payload_encryption: false` and describes the formats wanted:

```javascript
media_params: {
  audio: {
    content_type: 2,
    sample_rate: 1,
    channel: 1,
    codec: 1,
    data_opt: 1,
    send_rate: 20
  },
  transcript: {
    content_type: 5,
    src_language: 9,
    enable_lid: false
  }
}
```

Read in order, the audio values request RAW_AUDIO at 16kHz, mono, in L16 (PCM), as a mixed stream sent in 20ms chunks. The transcript values request TEXT in English, and `enable_lid: false` fixes the language so that it does not switch automatically.